A procurement specialist sends three supplier brochures to Claude at once and asks which one offers on-site installation. The answer is useful, yet her team's tool gives no sign of which brochure a given detail came from, so she opens all three and searches.

Citations in the Claude API record this for every cited claim. With `"citations": {"enabled": True}` (Python) on each document block, a citation includes `document_index`, which tells which document Claude is referencing and is useful precisely when several documents are provided. It also includes `document_title`, the title the developer assigned in that block's `title` field. If the brochures are titled with readable names such as `"supplier_a.pdf"`, the tool can show that name beside each claim and use `document_index` to match the claim to the right document.